A quiet session and an empty **Errors** tab don't prove that a Claude Code plugin's commands directory is populated. When the manifest's `commands` path exists without any `.md` files or a `SKILL.md` in a subdirectory, neither place shows a message. To see the problem, check the log that `claude --debug` writes to `~/.claude/debug/<session-id>.txt` and look for `Warning: No commands found in plugin <name> custom directory`.